**Q: We call Claude on several clouds. Do I need a separate Messages API payload builder for each one?**

One builder covers most of it. In the beta Create a Message examples, Claude Platform on AWS, both Google Cloud options (Anthropic managed and Google managed) and Microsoft Foundry share these body fields:

- `"max_tokens": 1024`
- `messages` holding one `user` message
- `"stream": false`
- `system` as an array of `{"type": "text", "text": ...}` blocks
- `"thinking": {"type": "adaptive"}`
- `tools` entries, each with a `name` and a JSON Schema `input_schema`

Google Cloud (Google managed) needs a special case. Its body omits `model`, which sits in the URL, and adds `"anthropic_version": "2026-10-21"`. The other three examples include `"model": "claude-opus-5-5"` in the body.